**Q: Our team lead owns one Claude Enterprise organization and offered to make a Compliance API key for a sister organization. Will that work?**

No. Two limits apply when an organization owner creates an Enterprise Admin API key. The key has to be for that owner's own organization, and the only scopes (permissions) it can carry are Compliance API scopes, such as `read:compliance_activities` or `read:compliance_org_data`. Your team lead's plan meets the second condition but fails the first.

Anything outside those limits goes to the primary owner, who can select any scope. That covers your sister-organization key, and it also covers a key for the team lead's own organization that needs a scope from another API, such as `read:spend_limits` or `write:members`.